**Q: Some of our Macs downloaded a Claude Desktop update but aren't restarting. Could a locked keychain be the cause?**

It could. In third-party deployments, which use the organization's own model provider, Claude Desktop v5.11492.0 (2026-11-12) changed the behavior tied to `autoUpdaterEnforcementHours` and `installedUpdateEnforcementHours`, the settings that time update restarts. With no number set, the restart on macOS waits while the keychain is locked, for up to 72 hours. The purpose is that a saved provider API key still opens after the restart.

With a number set, a locked keychain doesn't delay the restart. So check whether your configuration gives these settings a number: the keychain wait applies only when it doesn't.